A developer building an event-ticket assistant sends her first request asking Claude to find seats on a venue's website. A tool call comes back, yet no page was ever loaded. She had expected Anthropic to open the site.

The browser use tool (`browser_toolset_20260801`) is a client-side tool, meaning her application does the executing. Anthropic does not run browser actions, and it does not retain page content beyond standard API handling. Claude asks for a member tool such as `navigate` or `screenshot`; her code performs it with its own browser automation and returns the outcome in a `tool_result` block.

The browser session, downloads and uploaded files stay in her environment. What she returns to Claude, such as screenshots and page text, becomes API request content. The Python and TypeScript SDKs offer a browser toolset class, in beta, that runs the loop.